**Which Claude Code settings level can a developer not override?**

An administrator who needs a value to hold across the whole organization, whatever developers put in their user, project, or local files or supply through `--settings`, has to set it at the top level of Claude Code's settings. That level is called managed settings, and the organization pushes it out to each developer's machine. Lower levels keep influence only in a handful of security-sensitive cases, where their value continues to apply if it is the stricter one.